**A failed post that Claude explains in its own words**

When Claude Tag is posting a message in Slack rather than replying, and the guest check fails for lack of the `users:read` permission, the wording that people see varies, because Claude explains the problem itself instead of showing a set notice. What it is passing along is this error: "message not delivered: Claude can't check this channel for guests because the Slack app is missing a permission (users:read); a workspace admin must reinstall Claude to grant it."